A researcher keeps her simulation code in a git repository that lives only on her desktop and has never been pushed to GitHub. She wants Claude Code to work on it and wonders whether she has to set up GitHub first.

It depends on the kind of session. Local Claude Code sessions don't require GitHub, and neither do local sessions with Remote Control, which add chatting from claude.ai or the mobile app. A cloud session, which runs on a cloud VM, requires GitHub for a GitHub repository. The exception is when `--cloud` bundles the local repo; that flag is how a cloud session is started from the terminal:

```bash
claude --cloud
```

Cloud sessions need a Pro, Max, Ultra, or Team plan, or an Enterprise seat that includes Claude Code, and they use the repository only, not her local config.